In his first week at a retail group, a new financial analyst needs to learn how the books are organized: which companies exist, which accounts they use, and how the numbers are broken down. The group's financial model lives in Cube.

The Cube MCP server, offered through the Cube Software listing in the Claude marketplace, lets Claude explore a customer's Cube model. That exploration covers companies, the chart of accounts, and dimensions, which are the categories along which figures are organized. The listing gives Department, Entity, Product, Time and Scenario as examples of dimensions.

With the plugin added, the analyst can ask Claude to show the companies in the model, then the accounts, then the dimensions. The server's tools include `list_companies`, `get_chart_of_accounts` and `get_dimension_children`. According to the listing, his Cube permissions are enforced on each of these requests.